A winery changed its messaging last spring, but its drives still hold sales emails from four years ago and an older brand book. The owner asks how far back brand discovery will dig.

In Tribe AI's Brand Voice plugin for Claude Cowork, the discover-brand skill focuses on content from the last 12 months for operational, conversational and contextual sources. It searches further back only when looking for explicit brand documents such as style guides and brand books. When results include older content, it prefers the most recently updated version. Any source older than 12 months that is not ranked AUTHORITATIVE gets flagged, because it may reflect outdated positioning. The winery's brand book is thus a fair target despite its age, whereas a four-year-old email that surfaced without the AUTHORITATIVE rank would be flagged.